**Q: Our changelog is unreadable to anyone outside engineering. What would an agent that fixes this look like with the Agent SDK workshop's parts?**

It would look like the Release notes writer, an idea in Anthropic's Agent SDK workshop (anthropics/agent-sdk-workshop). The agent reads the changelog and writes human-readable notes.

The workshop maps it to the `code` and `knowledge` tool categories and to the `summarizer` and `writer` sub-agents. Of the ten ideas that run on the workshop's existing tool library, this is the only one that uses the `code` category. Don't confuse it with the Code reviewer idea, which needs a new tool, `get_pr_diff`, before it can work.